**Porting a curl script to Go. It posts to `/v1/messages/batches` on the Claude API. Where does that endpoint live in the Go SDK?**

It lives at `client.Messages.Batches`. That service is the Go SDK's entry point to the Message Batches API, the feature behind `POST /v1/messages/batches`, which takes ordinary Messages API requests and processes them asynchronously. Your curl POST becomes a call to `New` on that service:

```go
batch, err := client.Messages.Batches.New(ctx, anthropic.MessageBatchNewParams{
    Requests: requests, // []anthropic.MessageBatchNewParamsRequest
})
```

The same service holds the methods you need afterwards: `Get` checks the batch's status, and `ResultsStreaming` reads the outcomes once processing has ended. A batch that needs a beta feature goes through `client.Beta.Messages.Batches` instead, using the `Beta` twin of each type.